Two hostname exemptions on a TLS-intercepting forward proxy are the price of hiding the connect token of an MCP tunnel in Claude Enterprise. An organization that uses Tenant Restrictions should also expect a gap: connections exempt from inspection have no Tenant Restrictions header, so the restrictions don't cover them. This trade-off belongs to the inspection choice named "Exempt the tunnel client," the alternative to "Inspect all connections."